**Q: I assumed any computer toolset call in the Claude API beta comes straight from the model. Is that right?**

No. A call can come from the model directly, or from a server tool acting on the model's behalf. In the Claude API beta Messages reference, the computer toolset's tool use blocks (the `type: "tool_use"` blocks with `toolset_name: "computer"`, such as `BetaComputerKeyToolUseBlock` and `BetaComputerDoubleClickToolUseBlock`) have a `caller` field of type `BetaToolUseCaller`, which says which of those two parties invoked the tool call. The field is optional, so code that reads these blocks should handle the case where `caller` is absent.